AWS CloudTrail in your own AWS account is where to look for what is recorded about Anthropic's calls to a customer-owned Amazon S3 bucket on Claude Platform. With customer-owned storage, Anthropic's systems write Sealed Safety Data to your bucket and read it back to run automated safety monitoring. Access Transparency, which otherwise reports Anthropic's views of your data as `anthropic_access` events, currently keeps no record for data in that storage.